Claude Tag is an Anthropic product, in beta as of September 24, 2026, that lets a team add Claude to a Slack channel. Once added, Claude works alongside the team there, and members address it as @Claude when they make a request. It reaches outside tools through connectors, which can be attached to the channel by an admin or, since that date's announcement, come from a member's own Claude account.